**The default output of tax-season-organizer**

In Anthropic's small-business plugin, the tax-season-organizer skill defaults to a visual artifact, meaning an HTML page rendered in the house style. The page opens with the not-tax-advice line and places the deadline up top. Its lead stat tile shows the estimate or the 1099 count. It also carries the assumptions table and lists missing W-9s as rows, each with a pill. The documents meant for the accountant are handled separately and keep the structure defined in `reference/output-formats.md`.